About 40 credits buys one second of 1080p reference-to-video (R2V) output from Seedance 2.0, and the price rises linearly with length. A 4-5 second clip runs 160-200 credits, 8 seconds costs 320, 11 seconds 440, 12 seconds 480, 13 seconds 520, 14 seconds 560, and the 15-second maximum 600. These numbers are the QuickDesign skill's own, listed in its reference file `script-and-duration.md` and reported there as having been validated empirically.